**Heard that "on AWS" the Claude Managed Agents web tools don't exist. We use Claude Platform on AWS, so are `web_search` and `web_fetch` off the table for us?**

What you heard applies to Amazon Bedrock, not to your platform. The limitation that removes the built-in web fetch and web search tools is noted for Bedrock only. Claude Platform on AWS is grouped with the Claude API: Managed Agents is in beta there, for all models, with no such limitation attached.

So `web_fetch` and `web_search` are part of the agent toolset on Claude Platform on AWS, and like the other built-in tools they're enabled by default when you include the toolset in the agent configuration. The alternative of AWS's Web Search Tool through Amazon Bedrock AgentCore Gateway is meant for agents on Bedrock.